The head of security at an online furniture retailer hears from a customer about a website whose address looks almost the same as the store's own. That report raises a wider question for him: what can an outsider see of the company from the internet, and is any of it weak or set up wrongly?

His company uses Zscaler, so the `easm-review-attack-surface` skill in the Zscaler plugin for Claude applies. It reviews an organization's external attack surface using Zscaler EASM, the platform's attack surface product. The skill lists organizations and retrieves findings, which cover exposed services, vulnerabilities, and misconfigurations. It also checks for lookalike domains. The findings address his question about what is exposed, and the lookalike domain check addresses the customer's report about the near-identical address.